**Q: After reconnecting to a Claude Managed Agents session I replay the history and mark every event ID as seen. Later, some of my user messages never get handled when they're processed. What did I get wrong?**

You marked queued events as seen. An event in the history with no `processed_at` timestamp is still waiting in the queue, and the live stream sends it once it is processed. If its ID is already in your set, your dedupe check drops that delivery. Skip such events before touching the set (TypeScript SDK):

```ts
const seenEventIds = new Set<string>()
for await (const event of client.beta.sessions.events.list(session.id)) {
  if (!event.processed_at) continue // still queued
  seenEventIds.add(event.id)
  handle(event) // your handler
}
```